"If the main session never reads the workers' answers, how does it know which ones are done?" A software engineer with a taste for number theory asked this after starting `/math-proof:siege` from the math-proof plugin for Claude Code.

The skill gives that decision to its bookkeeping script. After a wave of workers returns, the orchestrating session runs the script's `answers` command, which prints one line per query. `{Q}: answered` means that `{Q}.answer.md` ends with that query's end line, so its worker finished. `{Q}: partial` means that a worker wrote something but never finished. The third status is `{Q}: no answer`. A line `TOTAL (n queries): …` follows with the three counts.

The end line that each worker is told to write last is:

```
=== END OF ANSWER {Q} ===
```

`{Q}` is the query's file stem, such as `round2_q3`.